**Zapier's take on where Cowork plugins and skills are heading?**

From "connect one app" to "install a workflow." That is how Joe Stych, Head of Product Marketing at Zapier, described the way the Claude Cowork plugin and skills architecture was maturing, speaking in Anthropic's customer Q&A with the company. What gets installed, in his account, bundles three things together: config, skills (reusable instructions for the tool) and actions. Stych offered this as Zapier's perspective, and he added that it "aligns well with how we think about integrations," which are Zapier's core business.